**Where should a confirm-before-sending check live?**

*I'm new to agents. Claude has a `send_email` tool, and I want a yes/no prompt before any message goes out. What's the right structure?*

This is human-in-the-loop approval, and the recommended structure is the manual agentic loop: your code calls Claude, sees the `send_email` request, asks the person, and only then runs the function.

If you prefer to stay on the SDK tool runner (beta), which executes tools automatically, put the gate inside the tool's run function. Ask for confirmation there, and on a "no", return a "user declined" result instead of sending the email. That pattern works in every SDK that has the runner. Denying from the runner's loop does not: Python and C# still run the function, and Go has no way to do it.